The schema rules for structured outputs on Claude Platform govern the JSON schema that a Claude API request sends in `output_config.format` to make Claude's response follow a set shape. They cover four areas: which JSON Schema features are supported, property order, complexity limits, and schema compilation. The first area matters directly for a raw schema taken from a file, an OpenAPI spec, or runtime code, because an unsupported feature returns a 400 error and must be removed before the request is sent.